# The Claude Code session as a test environment for connector file transfers

File transfers move files between Claude and a tool on a remote MCP server, through an experimental MCP extension that may have breaking changes. A correct server can still move no file when the Claude Code session is set up wrongly. Four properties of the session matter.

**Version.** The default is the newest version from the `latest` release channel. A developer whom Anthropic gave a version to test with installs that version and turns off auto-updates.

**Identity.** The session is signed in with the Claude account that the connector was added to, and no API key is set. Being signed in to another organization can leave files unmoved with no error. The `/status` command at the Claude Code prompt is the check, and signing in with the right account is the fix.

**Mode and environment.** After signing in, the developer quits and starts an interactive session in a new terminal. Plan mode and Don't Ask mode are ruled out for the test, and print mode (`claude -p`) is a known cause of no file moving. Claude Code also transfers no files in a session where `DISABLE_TELEMETRY`, `DO_NOT_TRACK`, or `CLAUDE_CODE_DISABLE_NONESSENTIAL_TRAFFIC` is set, so all three must be unset.

**Server entry.** Any other entry for the same server, such as a plugin's or an administrator's, is used in place of the connector added from the Connectors Directory. The `/mcp` command finds or turns off such entries, and it shows a replaced connector as hidden. An entry that the developer added is removed by running `claude mcp remove` with its name in the terminal.